**Staff keep approving apps on their own**

While preparing to roll out Claude's Microsoft 365 connector at a furniture manufacturer, Henrike finds that employees have been clicking "accept" for assorted calendar and note-taking apps. Her workaround is a monthly email asking everyone to check with IT first.

A setting in Microsoft Entra replaces that email. To keep people from approving other apps' access to the organization's Microsoft 365 data themselves, a Global Administrator opens Entra ID > Enterprise apps > Consent and permissions > User consent settings and chooses "Do not allow user consent." The connector, which gives Claude access to Outlook, SharePoint, OneDrive and Teams, has its own approval path for work or school accounts: a Microsoft Entra Global Administrator completes a one-time consent before anyone in the tenant can connect.